Success and failure arrive through the same event type in Claude Managed Agents, so an application that reports results has to tell them apart. After `session.status_idle` ends the stream loop, a normal completion is identified by the `stop_reason.type` value `end_turn`. A terminal failure calls for one more step, a lookup of the error state with `sessions.retrieve()`, and the value that identifies it is `retries_exhausted`.